**I assumed any tool could go async if I mark its result as running. I did that for a wait call and the API refused. Wrong assumption?**

Yes. On the Messages API, calls to a tool that isn't a custom tool can't be async, and both the wait tool and the bash tool fall in that group. Giving such a call a running result triggers a 400 containing `only when the call's tool is a custom tool that the request defines`.

Edit `messages` so the call has exactly one result: replace its existing results with a single final result. Send that result once the tool has finished, as you would for any ordinary tool call. The path at the start of the error message points to the running result you need to replace.